**Gating CI on the quality of a Claude Code plugin skill**

A CI job can fail when a plugin's skill scores too low, provided the evaluation tool signals that through its exit code. For skills shipped in a Claude Code plugin, `claude plugin eval` does this by returning a non-zero exit status below a threshold. Its scores come from graders, written either by you or by the tool. Every prompt gets an isolated session and is run both with the plugin loaded and without it.